A Java developer at a tile importer reads one Slack channel with inherited values included and likes the result. Her company-wide report of Claude's settings uses list calls, though, and she assumes it must follow up with one request per channel to get the same view.

In the Claude Tag API, a beta for Claude Enterprise organizations only, the option isn't limited to single reads. An organization-wide audit sends `include_inherited` set to `true` on List Slack Workspaces, then on List Slack Channels for each workspace, just as on a single channel read. It asks for the settings that apply once inheritance is counted.

The name depends on the SDK:

| SDK | Spelling |
|---|---|
| Python | `include_inherited` |
| Java, PHP | `includeInherited` |
| C#, Go | `IncludeInherited` |

Her Java code therefore sets `includeInherited` on both list calls and reads every page of each list.